Suppose your end customers are registered as user profiles in a Claude API organization, while their Claude requests run on a cloud platform. One task remains before the first request carries a profile ID: the cloud side must be linked to the organization holding the profiles. What gets linked depends on the platform. It is the Google Cloud project for Vertex AI, the AWS account for Amazon Bedrock, and the organization that holds the Foundry resource for Microsoft Foundry deployments hosted on Anthropic.